**A default workspace archived too soon**

The default workspace of a Linked billing app (Claude Platform OAuth, beta) runs requests that use customers' own access tokens. If the earlier one is archived too soon during a move, stop refreshing its customers at once.

| When | With a refresh token | Without one |
| --- | --- | --- |
| Before a new default workspace is chosen | Refreshes get `invalid_grant` | The access token stops working within a few minutes |
| After one is chosen | A refresh ends the connection | Stays linked |